**Q: Did Respiro ever make it past the hackathon stage? I heard it reached the App Store in about six weeks with real users.**

That is right. Anthropic's May 1, 2026 profile reported that Respiro, the iOS stress management app built by Kostiantyn Vlasenko with Claude Code, was live on the Apple App Store and had hundreds of users. The timeline is Vlasenko's own account: he said that going from the initial idea to a full-featured, App Store-ready version took just under six weeks. The profile also said the app ran on an architecture involving 15+ specialized subagents, meaning agents that each handle a particular role, which Vlasenko built and orchestrated himself.